The `sonnet` alias in Claude Code, suited to lighter, well-scoped tasks, advanced twice on the Anthropic API before its v2.1.354 move to Sonnet 5.6. In v2.1.197 it changed to resolve to Sonnet 5. In v2.1.284 it changed again, this time to Sonnet 5.5. Both of these earlier updates were specific to the Anthropic API.